**I want to write a small Claude Code plugin. Do I really have to set up a marketplace just so it gets loaded?**

No. Claude Code 2.1.157, released May 29, 2026, began loading plugins found in `.claude/skills` directories automatically, with no marketplace required. The same release added a command that scaffolds a new plugin, meaning it generates the starting point for you, and it does so in `.claude/skills`:

```bash
claude plugin init my-plugin
```

The general form is `claude plugin init <name>`, where you supply the plugin's name. Since the scaffold lands in a directory that 2.1.157 loaded automatically, the two changes fit together: you create the plugin with `init`, and it needs no marketplace to be picked up.